Wordier, more descriptive prompts are what the QuickDesign skill asks for when working with one particular QuickDesign video model. Seedance R2V (reference-to-video) lets a prompt lean on tags such as `@Image1`, but this model has no such reference grammar, so the written description has to do more of the work than it would in Seedance. The model is Kling 3 Pro.